**Q: Linear vs. time decay attribution. How do they differ?**

Both spread the credit for a conversion across multiple marketing touchpoints, but they weight them differently. The performance-report skill in Anthropic's marketing plugin says linear attribution gives every touchpoint equal credit. It is best for representing all channels fairly, though it does not reflect the relative impact of each one. Time-decay attribution gives more credit to touchpoints closer to the conversion. The skill describes it as a balanced view that favors recent interactions, with the limitation that it may undervalue awareness.